**Design note: reading the shadow scale that Claude gives MCP Apps**

Among the style variables that Claude's host client passes to an MCP App (an interactive interface displayed in the conversation) are four drop-shadow tokens. Their names are `shadow-hairline`, `shadow-sm`, `shadow-md`, and `shadow-lg`. They fall into two structural kinds.

**One layer.** `shadow-hairline` is the only single shadow in the set. Its value is `0 1px 2px 0 rgba(0, 0, 0, 0.05)`, and its alpha of 0.05 is the lowest of any shadow token.

**Two layers.** The other three tokens each list two shadows separated by a comma, and every one of those layers uses black at an alpha of 0.1:

- `shadow-sm`: `0 1px 3px 0 rgba(0, 0, 0, 0.1), 0 1px 2px -1px rgba(0, 0, 0, 0.1)`
- `shadow-md`: `0 4px 6px -1px rgba(0, 0, 0, 0.1), 0 2px 4px -2px rgba(0, 0, 0, 0.1)`
- `shadow-lg`: `0 10px 15px -3px rgba(0, 0, 0, 0.1), 0 4px 6px -4px rgba(0, 0, 0, 0.1)`

Comparing first layers shows the progression. The vertical offset moves from 1px in `shadow-sm` to 4px in `shadow-md` and 10px in `shadow-lg`, and the blur moves from 3px to 6px to 15px.

**Using one.** A shadow token is a CSS custom property like any other host token, so an MCP App's stylesheet reads it with `var()` and two leading dashes:

```css
.card {
  box-shadow: var(--shadow-md);
}
```

Swapping in `var(--shadow-hairline)` selects the single-layer shadow instead.